**Which Claude models have three fallback choices?**

*Terse one: who gets the most fallback options, and what are they?*

Claude Fable 5.2 and Claude Opus 5.6 do, with three permitted fallback models apiece. These are the models that may appear in a `fallbacks` list or receive a retry that redeems fallback credit after a refusal.

For Claude Fable 5.2, they are `claude-fable-5-1`, `claude-opus-5` and `claude-opus-4-8`. For Claude Opus 5.6, they are `claude-opus-5-5`, `claude-opus-5` and `claude-opus-4-8`.

Two IDs overlap and one differs. `claude-opus-5-5` isn't permitted for Claude Fable 5.2, and `claude-fable-5-1` isn't permitted for Claude Opus 5.6. Any of these models counts as not permitted if you can't access it.